Nov 30, 2026 was the day a Sonnet model was retired from Microsoft Foundry, Claude Models on Google Cloud (Anthropic managed), Claude Platform on AWS and the Claude API. The model was Claude Sonnet 4.5, with the full ID `claude-sonnet-4-5-20250929`. AWS users need to separate two offerings here: Claude Platform on AWS followed that date, but Amazon Bedrock's `bedrock-runtime` continues to serve Claude Sonnet 4.5.